A chat that a project's owner opened from a Cowork session depends on that session. If the session is removed along with a project in claude.ai's new projects experience, the chat may no longer accept messages, and a Claude Enterprise organization should not count on it still being there afterward. The Compliance API call with this side effect is Delete project.